**How Claude Tag enforces DM limits for members without a Claude account**

Claude Tag's limit check for Slack members without a Claude account runs when each direct message arrives. The limits are 7 days, $50 of usage (or a lower **Default spend limit**), and 50 sessions per member. Because the check happens at message arrival, work that is already running when a limit is reached can finish past it. The member's next DM then gets a prompt to connect a Claude account. After connecting, the member's DMs run on their own Claude account and bill to their own seat.